**Giving one self-hosted Claude Code session its starting CPU and memory in Kubernetes**

To give a single Claude Code cloud session 4 GiB of memory as both request and limit, with 2 CPUs requested and bursts up to 4, an operator of a self-hosted environment (public beta, Team and Enterprise plans) edits the runner's Kubernetes container spec. The numbers cover one session and can be changed, since they are starting values only. They go under `requests` and `limits` in the `resources` block:

```yaml
resources:
  requests:
    cpu: "2"
    memory: 4Gi
  limits:
    cpu: "4"
    memory: 4Gi
```